**We don't use Git. Are shared design systems off the table?**

*I assumed Claude Desktop on 3P needs a Git repository to distribute our brand plugin.*

Git isn't required. A plugin marketplace, which is where an organization's design system plugins are published, can also be a file on a web server. For design systems, serve that file from your inference gateway or your bootstrap server.

A different web server works too, starting with Claude Desktop 6.6395.0, provided that you set two values: `manifestSha256` in the marketplace's entry, and `sha256` for the plugin's archive in `marketplace.json`.

When a design system doesn't show up, look for the plugin's name in `main.log`. For a web server, `unpinned` means that you need to set `manifestSha256`, and `unverified` means that the archive's `sha256` needs adding.